The environment key has to be in one of two places before the self-hosted sandbox demos in anthropics/claude-quickstarts will start: uncommented in the `.env` file, or exported in the current shell. The example line is commented out after `cp .env.example .env`, so the key has to be added as a live line:

```
ANTHROPIC_ENVIRONMENT_KEY=...
```

If the key is in neither place, `start.sh` responds with `set ANTHROPIC_ENVIRONMENT_KEY`.